`az ad app create` is the Azure command that makes the Microsoft Entra app registration representing the Claude API audience, meaning the recipient that tokens are requested for. One registration serves the whole tenant, and every workload requests tokens for it. The first command below captures the `APP_ID`. The audience resolves only after `az ad sp create` adds a service principal.

```bash
APP_ID=$(az ad app create --display-name claude-api-federation --query appId -o tsv)
az ad sp create --id "$APP_ID"
```